**People keep asking me to approve new connectors for Claude Enterprise. Do I need to invent a special approval process?**

No separate process is called for. Anthropic's administrator guide recommends that Claude Enterprise administrators maintain an allowlist, a list of the connectors and extensions your organization has approved, and route requests for new ones through the standard IT governance process you already have. When a team lead asks for a connector that isn't on the list, send the request down that existing path. This is one part of revisiting governance as usage grows, along with reviewing data retention policies, audit log cadences and project visibility defaults.